Sign in with Claude is a beta feature of Claude Platform that adds Claude as a sign-in option for a developer's application. People who have a Claude account can use it to sign up for the application or to sign in to it. There are two starting points: the developer's connector in Claude, and the developer's own app or website. The application receives the name and email address that the user approves. It never receives the user's Claude credentials.